The engineering plugin from the `anthropics/knowledge-work-plugins` repository, Anthropic's software engineering plugin for Cowork and Claude Code, is installed with two commands run in order. The first adds the repository as a plugin marketplace. The second installs the plugin under the name `engineering@knowledge-work-plugins`.

```bash
claude plugin marketplace add anthropics/knowledge-work-plugins
claude plugin install engineering@knowledge-work-plugins
```